Reaching Google's managed Claude offering, Claude Models on Google Cloud (Google managed), from Rust or Go starts with two dependency commands per language.

```bash
# Rust
cargo add anthropic --features vertex
cargo add tokio --features macros,rt-multi-thread

# Go
go get github.com/anthropics/anthropic-sdk-go/v2
go get github.com/anthropics/anthropic-sdk-go/v2/vertex
```

Rust turns the support on with a feature flag named `vertex`, whereas Go pulls in a second import path ending in `/vertex`. Once these are installed, the Anthropic SDK entry point is `vertex::Client` for Rust programs and `vertex.WithGoogleAuth()` for Go programs.